Precision, recall, specificity and false-positive rate are the metrics that a classification eval for a Claude app should report separately, next to overall accuracy. Precision and recall apply to the positives: precision is the share of positive predictions that were right, and recall is the share of true positives that were found. Specificity applies to the negatives and is the share of them correctly left unflagged. The false-positive rate is the share of negatives wrongly marked positive.